An in-house lawyer at a software company opens the AI policy his team wrote in 2024 and finds that it describes a workplace that no longer exists. The assistants people use every day are not named in it.

The policy-starter skill in Anthropic's claude-for-legal repository (ai-governance-legal plugin) gives this kind of gap as its reason for existing. It says that a lot of firms and in-house teams don't have a written AI usage policy yet, or are running on a 2024-vintage one. According to the skill, such a policy doesn't mention the state AI laws, the EU AI Act implementing acts, the 2025 COPPA amendments, or what the team actually ended up doing with Copilot and Claude for Work.

He can ask for a draft update to bring to a decision-maker:

```
/ai-governance-legal:policy-starter "update our existing policy for the 2026 state AI laws"
```